Only grants carry the claim `platform`, so demanding it, with the value `managed_agents`, makes up for Keycloak not checking `typ` on workload authorization grants signed by a self-hosted Claude Managed Agents deployment. Two pieces are needed. A client policy lists the deployment's identity provider in an `identity-provider-alias` condition and applies a client profile. Inside that profile, the component that limits the claim is the `jwt-claim-enforcer` executor.